**Up-front context and parallel tool calls**

Loading likely context up front and calling independent tools in parallel are two techniques that Anthropic's commerce agents guide (September 2, 2026) recommends for cutting model turns. For the first, when a user opens the assistant from a product page, or a merchant from a campaign dashboard, that page's data goes in the session context; answering from context costs no extra turns. For the second, the model is prompted to call many tools within a turn, and the results are returned in one user message as an array of tool results.